Nadia leads infrastructure at a logistics company whose developers run Claude Code on Amazon Bedrock. Her team has just put a gateway in front of its model traffic, and one group also uses the Bedrock Mantle endpoint. She wants to know which address setting applies to which endpoint.

Claude Code has a separate variable for each. `ANTHROPIC_BEDROCK_BASE_URL` overrides the Amazon Bedrock endpoint URL, and it suits custom Bedrock endpoints or routing through an LLM gateway. `ANTHROPIC_BEDROCK_MANTLE_BASE_URL` overrides the URL of the Amazon Bedrock Mantle endpoint.

Nadia places both under the `env` key of a settings file, so that they apply however `claude` is launched:

```json
{
  "env": {
    "ANTHROPIC_BEDROCK_BASE_URL": "https://gateway.example.com/bedrock",
    "ANTHROPIC_BEDROCK_MANTLE_BASE_URL": "https://gateway.example.com/mantle"
  }
}
```

In managed settings, deployed by an admin, the values reach everyone in her organization.